A tax or VAT ID can be added to the billing details of a paid Claude account on a Pro, Max, or Ultra plan purchased on the web. Adding one counts as a change to billing details, so it affects future invoices only. An invoice that Anthropic issued before the ID was added stays as it is, because issued invoices cannot be edited or reissued.